**Telling the Claude API where an MCP server lives (Go)**

An address and a name are what you supply to declare a server for the beta MCP Connector. Take a server at `https://mcp.example.com/mcp` that you call `my-server`. In the Anthropic Go SDK those two values fill the `URL` and `Name` fields of an entry in the request's `MCPServers` slice, whose element type is `BetaRequestMCPServerURLDefinitionParam`.

```go
server := anthropic.BetaRequestMCPServerURLDefinitionParam{
    URL:  "https://mcp.example.com/mcp",
    Name: "my-server",
}
// MCPServers: []anthropic.BetaRequestMCPServerURLDefinitionParam{server}
```